**Worked example: from a PKCE verifier to the Claude Platform OAuth approval page**

This shell and Python walkthrough builds a billing authorization request with Claude Platform OAuth (beta). PKCE ties the request to a secret `code_verifier` of 43 to 128 characters. The request carries only the challenge, `BASE64URL(SHA256(code_verifier))` with padding removed.

```python
import base64, hashlib, secrets

code_verifier = secrets.token_urlsafe(64)  # 86 characters
digest = hashlib.sha256(code_verifier.encode("ascii")).digest()
code_challenge = base64.urlsafe_b64encode(digest).rstrip(b"=").decode()
```

Next, the back end posts to the pushed authorization request (PAR) endpoint. The first three fields authenticate the app; `client_id` is mandatory even though an assertion, a JWT from the app's identity provider, is present.

```bash
curl https://auth.claude.com/v1/oauth/par \
  -H "Content-Type: application/x-www-form-urlencoded" \
  --data-urlencode "client_id=$CLIENT_ID" \
  --data-urlencode "client_assertion_type=urn:ietf:params:oauth:client-assertion-type:jwt-bearer" \
  --data-urlencode "client_assertion=$ASSERTION" \
  --data-urlencode "response_type=code" \
  --data-urlencode "redirect_uri=$REDIRECT_URI" \
  --data-urlencode "scope=billing:attribution offline_access" \
  --data-urlencode "state=$STATE" \
  --data-urlencode "code_challenge=$CODE_CHALLENGE" \
  --data-urlencode "code_challenge_method=S256" \
  --data-urlencode "connection_type=organization_shared" \
  --data-urlencode "connection_auth_target=platform" \
  --data-urlencode "user_profile_id=$USER_PROFILE_ID"
```

The same client authentication fields go in the body of every `POST` to the token and revocation endpoints too. A confidential client that uses a client secret drops both assertion fields and sends `client_secret` in their place.

Success is HTTP 201, so code that tests for 200 alone will misread it. The response contains `request_uri` and `expires_in`. The browser's URL then needs just two parameters, and none of the other fields are repeated:

```python
from urllib.parse import urlencode

url = "https://auth.claude.com/oauth/authorize?" + urlencode(
    {"client_id": client_id, "request_uri": request_uri}
)
```

Keep `code_verifier` on the back end, because the later code exchange sends it.